**New to MCP Apps here. When Claude wants to use a tool inside my app's UI, does it just run, or does the user get a say?**

The user gets a say. Before running an app tool, meaning a tool that your view registers to let Claude change what's on screen, Claude asks the user for approval. The exception is when a choice the user saved earlier, such as **Always allow**, already covers the call.

**Always allow** is an option that the prompt can offer, and once it's chosen Claude can run that tool on later calls without asking. Should the user decline, your tool isn't called at all, and Claude gets an error result telling it so.